A team lead at a small web agency has heard that Claude can be given extra help with interface work. Before recommending anything to her developers, she wants to know what the add-on is called, where it is listed, and how many people have installed it.

The add-on is Frontend Design, a plugin listed in the Claude marketplace at claude.com/marketplace/plugins/frontend-design. The listing sums it up in one line: "Frontend design skill for UI/UX implementation". UI/UX stands for user interface and user experience, so the skill concerns building the screens that people see and use. On adoption, the listing showed 1,134,112 installs. It also carries a "View source" link to the plugin's source, which she can open to look at the plugin before passing it on to her team.